**Clearing on exit and profile cleanup in Claude for M365**

"Clearing on exit" and "profile cleanup" are two causes of a lost Claude for M365 sign-in. The first refers to a browser setting or policy that clears site data or uses temporary profiles, which is likely to remove the sign-in whenever the browser closes. The second applies on desktop, where a virtual desktop that does not keep the user profile, or cleanup that deletes Office's add-in storage, is likely to remove it.